While preparing a university lab's move to a new login service, Kwame notices that the old system lists a researcher as `j.ramirez@example.edu` and the new one has `jose.ramirez@example.edu`. Both addresses reach the same inbox, so he is tempted to ignore the difference.

He should fix it first. When a Claude or Claude Console organization that already uses single sign-on (SSO) switches to a new identity provider (IdP), the email attribute sent for SSO and for SCIM, the sync through which the IdP provisions users, must exactly match what the previous IdP used. This holds for every user. If the addresses don't match exactly, those users are provisioned with duplicate accounts.

Before beginning the migration steps, Kwame compares the SSO and SCIM email attribute for all users and sets the new IdP to send `j.ramirez@example.edu` for this researcher, the same value as before.